Marcus designed his travel-itinerary app on the assumption that the user had already told Claude a destination and dates. He is about to let people launch it directly, and his first screen has nothing to show without that earlier chat.

Direct launch in Claude happens through an entry point, a mark on a remote connector's tool that lists its MCP App on the Artifacts page. What opens is a view, meaning one rendered instance of the app's UI in Claude. When a user opens the app from an entry point, the view starts with no request from the user and no existing conversation. On the web, every launch from an entry point opens the app in a new conversation.

His itinerary screen therefore needs a useful starting state of its own, with no reliance on earlier messages.